**Q: Who wrote Anthropic's piece about a sales rep in Japan using agents, and what's it about?**

A: The article is "How an Anthropic BDR in Japan runs his day with Claude Managed Agents," which Anthropic published on October 16, 2026. BDR stands for business development representative, and the author, Shahboz Ibragimov, holds that role on Anthropic's Japan team. His job there is to show Japanese companies how Claude can simplify and automate their workflows. In the article he described how he clears his inbound queue and drafts bilingual customer emails, in Japanese and English, using two products: Claude Managed Agents and Claude Tag.